Skills enabled for your claude.ai account load in both local and cloud sessions in the Code tab of Claude Desktop. There is one exception: when your organization sets `disableSideloadFlags`, local sessions don't load them. The two session types also treat these skills differently. A local session loads them in addition to the personal skills in `~/.claude/skills/`, while a cloud session loads the account skills instead of that directory.